**`mcp-publisher login dns` in GitHub Actions**

`mcp-publisher login dns` authenticates a GitHub Actions job to the MCP Registry (the Model Context Protocol server registry, currently in preview) using DNS authentication. It takes a `--domain` value and a `--private-key` value, the latter read from the `MCP_PRIVATE_KEY` secret. The `example.com` shown below is a placeholder and must be changed to your own domain name. Once the login succeeds, `./mcp-publisher publish` sends the server to the registry.

```yaml
- name: Authenticate to MCP Registry
  run: ./mcp-publisher login dns --domain example.com --private-key ${{ secrets.MCP_PRIVATE_KEY }}

- name: Publish server to MCP Registry
  run: ./mcp-publisher publish
```